Claude Opus 5.5 (`claude-opus-5-5`) was the fallback, not the default, in Anthropic's November 23, 2026 notice deprecating Claude Opus 4.5 (`claude-opus-4-5-20251101`) on the Claude API. The notice told developers to move to Claude Opus 5.6 (`claude-opus-5-6`). That model comes with a data retention requirement, and the notice directed organizations unable to meet it to Claude Opus 5.5. Both models were listed as recommended replacements ahead of the January 22, 2027 retirement date.